On a Wednesday afternoon, the chief financial officer of a construction company asks the associate general counsel, Kwame, for news on one contract dispute. Kwame needs to write to the outside firm handling that case today, and he has no reason to contact the other firms or wait for next week.

His team uses the Litigation Counsel Plugin (`litigation-legal`) from Anthropic's claude-for-legal repository, where status-request drafts to outside counsel can be produced ad hoc at any time. There are two forms:

```
/litigation-legal:oc-status
/litigation-legal:oc-status --slug=[slug]
```

The first form applies the default filter. The second drafts for one matter only, with `[slug]` replaced by that matter's short identifier. Kwame chooses the second form for the contract dispute, then reviews the markdown draft that appears in the day's folder under `oc-status/`.